For agents to act autonomously, admins must first set up roles for an enterprise's knowledge workers, and the information security guardrails fall into place once that mapping exists. This is how Quantium's Justin Spratt described what a good rollout of Claude Cowork requires. Cowork provides agentic capabilities for non-technical knowledge work. Spratt gave the account in Anthropic's Claude Enterprise customer Q&A with Quantium, an Australian AI and data analytics firm.